**One model lineup across four platforms**

Four platforms share the same browser-capable models: Microsoft Foundry (hosted on Anthropic), Claude Models on Google Cloud (Google managed), Claude Models on Google Cloud (Anthropic managed) and the Claude API. By family, these are Claude Haiku 5.5; Sonnet 5, 5.5 and 5.6; Opus 4.8, 5, 5.5 and 5.6; Fable 5, 5.1 and 5.2; and Mythos 5, 5.1 and 5.2. Each of them supports the browser use tool, `browser_toolset_20260801`, via the Messages API.